**Path or header: selecting a workspace when updating a deployment**

Someone converting a Managed Agents deployment update from Claude Platform on AWS to Google Cloud (Anthropic managed) has to relocate the workspace value. In the AWS example of the beta Update Deployment endpoint, a header holds it, written `anthropic-workspace-id: $ANTHROPIC_AWS_WORKSPACE_ID`. In the Google Cloud example, the URL holds it, between the location and `/invoke`:

```
/locations/global/workspaces/$ANTHROPIC_GOOGLE_CLOUD_WORKSPACE_ID/invoke/v1/deployments/$DEPLOYMENT_ID
```

The two forms are therefore the `anthropic-workspace-id` header for AWS and the `workspaces/` path segment for Google Cloud.